Paralysis sets in when a research goal commits to nothing and the options are too many. One meaningful constraint resolves it, according to the Parameter Fixation Strategy skill in Anthropic's bio-research plugin. A scientist could commit to the CAR-T platform and look for the best applications, to autoimmune disease and look for the best cell engineering approach, or to one rare disease and let methods emerge. The skill files this case, "Impactful Cell Engineering," as under-constrained.